**Orca plus Claude Enterprise: what's visible?**

*We already have Orca. What would connecting Claude add?*

Orca Security extends its unified platform to Claude Enterprise through the Claude Compliance API, which lets security platforms monitor Claude activity. Your team gains visibility into Claude identities, access, AI workspaces, and the sensitive data within them. Orca uses that view to surface risk, enforce least privilege, and track compliance. To connect it, have your organization's Primary Owner enable the Compliance API at Organization settings > API, then click "+Create key" under Keys. The Primary Owner can create a key covering every linked organization, while Owners can create keys limited to their own organization. The Orca Security setup guide covers the rest.